Counting tokens through Amazon Bedrock from Go takes the IAM permissions `bedrock:CountTokens` and `bedrock:InvokeModel`, plus a client made with `bedrock.WithConfig` or `bedrock.WithLoadDefaultConfig`. The Anthropic Go SDK enabled this on 2026-12-16 in version 2.23.0, sending the work to Bedrock's CountTokens API, which covers some models only, and leaving the user profile ID out of the request. The methods to call are `Messages.CountTokens` and, for beta, `Beta.Messages.CountTokens`.